# Decision guide: when to call Create Service Account Workspace Member

The Claude API endpoint `POST /v1/organizations/workspaces/{workspace_id}/service_accounts` adds a service account to the workspace identified by `workspace_id`. It needs an OAuth access token with the `org:admin` scope and does not take Admin API keys. Work through these questions before calling it.

**Is the target the default workspace, and is `workspace_user` enough?** Then the membership exists already. Each service account is implicitly a `workspace_user` member of the default workspace. Call the endpoint for that workspace when the service account should hold a role that you choose.

**Should the service account join another workspace?** Call the endpoint with that workspace's ID in the path, and send `service_account_id` and `workspace_role` in the body.

**Is it already an explicit member, but with the wrong role?** Use the same endpoint again. The value in the new request replaces the existing `workspace_role`.

**Which role value should go in the body?** The parameter's type is `NoBillingWorkspaceRole`, so the choice is among `"workspace_user"`, `"workspace_restricted_developer"`, `"workspace_developer"` and `"workspace_admin"`. Base the choice on two considerations, because the role governs both:

1. What the service account needs to do in the workspace.
2. Which workspace-scoped permissions it must be able to receive when it authenticates through federation.

**Is either side archived?** Do not make the call. An archived workspace answers with HTTP 400, and an archived service account is rejected because it cannot be added.